The `envHelper` script on a `stdio` entry of `managedMcpServers` in Claude Desktop on 3P supplies environment variables to a local MCP server, and it gates that server's startup: if the script fails, the server does not start. Administrators should write the script so that it fails when a value is empty. When there is nothing to set, it must still print `{}`, since empty output counts as a failure.

```sh
#!/bin/sh
# Nothing to set for this server
echo '{}'
```